Before answering any setup questions, the head of IP at a medical device company asks what the plugin will keep track of and whether her answers are permanent.

The orientation in the `ip-legal` cold-start interview (anthropics/claude-for-legal), which Claude gives after the user picks quick or full setup, addresses both points. It says the plugin maintains three kinds of record. One is a practice profile covering the brand watch list, approval chain and C&D (cease-and-desist) triggers. Another is a portfolio register with renewal deadlines. The third is clearance and triage memos kept per matter.

The orientation also says the plugin learns her practice-area mix, jurisdiction footprint, enforcement posture and approvers, and writes them into a plain-text file that every skill in the plugin reads from. On permanence, it ends: "Everything you answer can be changed later."